`incidents` is the capability slot in Anthropic's oncall-kit that identifies where a team's incident records live. The kit's `oncall-setup` skill treats threads in the on-call channel as the zero-infrastructure default. The alternatives are per-incident channels (if the team's incident tooling provisions them), pager incident objects, or tickets. The skill tells Claude to ask the human how an incident is declared today, to bind the slot to that answer, and never to invent a new incident process during setup.